A developer on an engineering team is building a bot that triages bug tickets. Its agent reaches the issue tracker through MCP tools that need OAuth sign-in. The credentials are already stored on Claude Platform, and he needs the exact code that connects them to a run.

In Claude Managed Agents (beta), that credential store is a vault, and each run is a session. The link between them is the `vault_ids` parameter on the session create call, next to the required agent and environment IDs. It takes a list of vault IDs, so even a single vault goes inside brackets.

Using the Python SDK:

```python
vault_session = client.beta.sessions.create(
    agent=agent.id,
    environment_id=environment.id,
    vault_ids=[vault.id],
)
```

Here `agent`, `environment` and `vault` were all created beforehand. The session references the vault for its stored OAuth credentials, and Anthropic takes care of refreshing tokens.